**Following two Claude Science switches**

Rafael runs the computing cluster for a physics department. He wants a weekly note on whether anyone changed the Claude Science options for SSH hosts or for scientific model endpoints, and so far he has been taking screenshots to compare.

The Compliance API replaces the screenshots. His job can call `GET /v1/compliance/activities`, pick out `ClaudeOrganizationSettingsUpdated` activities and scan each `updates` array for two types:

- `claude_science_ssh_hosts_enabled` marks a change to the Claude Science SSH hosts setting.
- `claude_science_scientific_model_endpoints_enabled` marks a change to the scientific model endpoints setting of the standalone Claude Science desktop app.

One parser serves both, because each entry has a `previous_value` and a `current_value` that are boolean or null. A page can hold fewer than `limit` activities while `has_more` is `true`, so the job continues until `has_more` is `false`.